# Briefing for an Incoming Supervisor: Reading an Inherited Guide

An attorney taking over a law school clinic that uses the legal-clinic plugin, from Anthropic's claude-for-legal repository, may find practice-area guides left by a predecessor. Each was written with `/legal-clinic:build-guide` and configures student-facing skills for one practice area.

**Authorship and age.** The header shows when the guide was last updated and names the supervising attorney, as taken from CLAUDE.md. Below it come the template's five sections, in order: Intake, Pedagogy posture, Review gates, Cross-plugin checks, and Local rules and jurisdiction.

**Teaching approach.** Pedagogy posture describes how work is divided between skill and student. The `pedagogy_posture_default` setting takes `assist`, `guide` or `teach`. Three optional settings override it by document type: `pedagogy_posture_client_letter`, `pedagogy_posture_memo` and `pedagogy_posture_draft`. The predecessor's rationale, a sentence or two, sits in this section to help the next semester's supervising attorney understand why the posture was chosen.

**Supervision.** The Review gates section, which records what the supervisor reviews, is only part of the picture. The clinic's supervision model (formal queue, configurable flags or lighter-touch) was set at cold-start setup. A guide does not override that model, and its gates refine it for the one practice area.

**Skills from other plugins.** Each row of the Cross-plugin checks table names a skill in `plugin:skill` form, such as `litigation-legal:chronology`, states when students use it, and gives the supervision wrapper that applies.

**Courts and forms.** Local rules and jurisdiction lists the courts, either those in CLAUDE.md or additional ones for the practice area. It also carries pointers to the local rules and forms particular to that practice area.